**Q: OpusClip, Claude Code, sales call review: what changed, in numbers?**

Coverage went from 5–10% to 100%. Before Claude Code, OpusClip reviewed sales calls manually and got to only 5–10% of them, so the vast majority of rep performance went unreviewed. Anthropic's case study reports that with Claude Code the video clipping company automated review for 100% of its sales calls, and that a structured coaching brief is generated for every conversation. The change covers both how much is reviewed (all calls instead of a tenth or fewer) and how the review is done (automatically instead of by hand).